An engineer at a freight logistics firm moves from the route-planning team to the customs-paperwork team. She stays in the company's Anthropic organization, but each team has its own workspace, and her access needs to follow her. The platform team wants its transfer script to handle such moves.

Membership of a single workspace is its own resource in the Admin API, the Claude Platform API for managing an organization. Workspace members live at `/v1/organizations/workspaces/{id}/members`, where `{id}` is the workspace's ID. In the Python SDK (releases from August 26, 2026 on), the accessor is `client.beta.organization.workspaces.members`, with `add`, `list`, `update` and `remove`.

For this transfer, the script uses `add` on the customs workspace and `remove` on the route-planning workspace, then confirms the result with `list`. From a terminal, the `ant` CLI offers the same four operations as `ant beta:organization:workspaces:members add|list|update|remove`.